**Q: Printing whole message objects from the Python Claude Agent SDK is unreadable. How do I show only the agent's text plus status and cost?**

Branch on message type. An `AssistantMessage` has a `content` list, and you print `block.text` for each `TextBlock` in it. A `ResultMessage` carries `subtype` (such as `success`) and `total_cost_usd`.

```python
from claude_agent_sdk import AssistantMessage, ResultMessage, TextBlock


def print_response(message):
    if isinstance(message, AssistantMessage):
        for block in message.content:
            if isinstance(block, TextBlock):
                print(block.text)
    elif isinstance(message, ResultMessage):
        cost = (
            f"${message.total_cost_usd:.4f}"
            if message.total_cost_usd is not None
            else "N/A"
        )
        print(f"[done: {message.subtype}, cost: {cost}]")
```

Check that `total_cost_usd` is not `None` before formatting it, as above. The status line comes out like `[done: success, cost: $0.0042]`.